**Class-derived tools in the Anthropic Java SDK**

A class-derived tool is a Claude API tool definition that the Anthropic Java SDK generates automatically from the structure of an arbitrary Java class. Two rules apply. The class name, converted to snake case, provides the tool name. The fields of the class define the tool's parameters. The class below therefore describes a tool named `get_weather` with a `location` parameter.

```java
@JsonClassDescription("Get the weather in a given location")
static class GetWeather {

    @JsonPropertyDescription("The city and state, e.g. San Francisco, CA")
    public String location;
}
```